**Q: I swear the Routines page on claude.ai/code had a calendar. I can't find it anywhere. Did it get tucked into a menu?**

It was removed. The Claude Code 2.1.271 release of September 14, 2026 gave the Routines page in Claude Code on the web a new layout and took out its calendar view in the same change.

The new layout had two tabs, named Yours and Templates. Routines appeared as cards arranged in two columns, and the cards showed run status. To see how a routine's runs are going, look at its card on the Routines page, since that redesign left no calendar to open.